**Beginner question: which inputs does the `view` command in Claude's memory tool take? I assumed I'd need separate "list" and "read" handlers.**

A single `view` command does both. Its `path` can point to a directory, in which case you return a listing, or to a file, in which case you return the contents. Text-file views may also carry an optional `view_range` of the form `[start_line, end_line]`:

```json
{
  "command": "view",
  "path": "/memories/project_log.txt",
  "view_range": [1, 10]
}
```

That request asks for lines 1 through 10. An end value of `-1` means the end of the file, so `[25, -1]` covers line 25 onward. Lines are counted from 1. Your application runs the request, because the memory tool is client-side, and sends the text back in a `tool_result` block.